**Metadata versus content in Claude Enterprise records**

A request for the text of a Claude conversation cannot be met with a list of who did what when. In Claude Enterprise, the record that tracks admin and member actions while leaving out every prompt and completion is the audit log. The record that holds conversation content is the Compliance API, and since it includes audit log events too, it supplies the metadata and the content together.